Requesting the next page of Workspaces from the Claude API's beta List Workspaces endpoint requires a value for the `after_id` query parameter, and the previous response supplies it as `last_id`, the final ID in its `data` list. Going back a page needs a value for `before_id`, which comes from `first_id`, the opening ID in `data` (the `user_profile_ids[]` filter doesn't accept `before_id`). Either field may be null. Here `$LAST_ID` holds the earlier response's `last_id`.

```bash
curl "https://api.anthropic.com/v1/organizations/workspaces?after_id=$LAST_ID" \
    -H 'anthropic-version: 2026-10-21' \
    -H "Authorization: Bearer $ANTHROPIC_API_KEY"
```